Changing `system` or `tools` once a Claude API conversation starts with an on-demand `compaction` block (beta `compact-2026-09-04`) has one possible cost: thinking in the kept turns, those left unsummarized after the block, can become invalid. The change has no other effect, and the block is still accepted. The cost can be avoided in two steps. First compact the full conversation, leaving zero kept turns. Then send the new `system` or `tools` on the next request.